The previous image digest is what lets you roll back an update of Claude Code's self-hosted Agent Proxy in Kubernetes. The example Deployment refers to its image as `<your-registry>/agent-proxy@sha256:<digest>`, so each build of the proxy's image is identified by its `sha256:` value. When you update the proxy, hold on to both the old digest and the image that it identifies. Keep them until a session works through the new pod.